In the middle of an incident call, the on-call engineer at a customer support vendor is asked whether anyone set special caps on the affected workspace. She has a terminal open and no wish to write a program for a one-off check.

A single curl command against the Claude API's List Workspace Rate Limits endpoint, which is in the beta part of the API reference, answers the question. With the workspace's ID in `WORKSPACE_ID` and her key in `ANTHROPIC_API_KEY`:

```bash
curl https://api.anthropic.com/v1/organizations/workspaces/$WORKSPACE_ID/rate_limits \
    -H 'anthropic-version: 2026-10-21' \
    -H "Authorization: Bearer $ANTHROPIC_API_KEY"
```

The key travels as a bearer token in the `Authorization` header, and the `anthropic-version` header is optional for this endpoint. Since the command has no query parameters, it returns every matching entry in one page and shows only the groups and limiter types with a workspace-level override, which is what she was asked about.